In a low-code workflow tool with only raw HTTP steps, a theater chain's IT generalist fetches Claude Tag data and gets just the first batch. She tries sending the number 2 to ask for the second batch.

The Claude Tag API, in beta for Claude Enterprise organizations, pages with cursors. While more results remain, the JSON response includes a cursor in `next_page`. Her workflow should copy that value exactly into the `page` query parameter of the next request, without parsing it, editing it, or building one by hand. The loop ends when a response contains `"next_page": null`.

All other query parameters must stay the same from one request to the next. In particular, `include_inherited`, which chooses between stored and inherited values, can't change partway through: doing so returns `400`.